**LG CNS and Claude Code: the main change for customers**

LG CNS, the IT services and digital transformation arm of LG Group, uses Claude Code to modernize decades-old enterprise systems. Anthropic's customer case study on the company reports that the most meaningful change for LG CNS's customers is not speed. Migrations that those customers had deferred for years are now realistic options. They are discussed as executable transformation roadmaps rather than as open-ended risks.